**Not every Claude stream event is text (PHP)**

*A developer writes:* I figured each item from `$client->messages->createStream` in the Anthropic PHP SDK was a chunk of Claude's reply that I could echo straight away. How do I pick out the words?

*Response:* The items are event objects, and only some carry text. A text fragment is an `Anthropic\Messages\RawContentBlockDeltaEvent` whose `delta` (the incremental piece) is an `Anthropic\Messages\TextDelta`. Test both with `instanceof`, because a delta can also be of another kind, such as an `InputJSONDelta` holding tool input.

```php
use Anthropic\Messages\RawContentBlockDeltaEvent;
use Anthropic\Messages\TextDelta;

foreach ($stream as $event) {
    if ($event instanceof RawContentBlockDeltaEvent && $event->delta instanceof TextDelta) {
        echo $event->delta->text;
    }
}
```

These classes apply to `$client->messages`; streams from `->beta->messages` use `Beta`-prefixed classes in `Anthropic\Beta\Messages`.